**Q: For a headless Zoom Video SDK bot on Linux, I assume creating fake PulseAudio devices with pactl is the recommended way to handle audio. Correct?**

Not quite. The Zoom plugin's PulseAudio guide, in the video-sdk skill of anthropics/knowledge-work-plugins, does show how to create PulseAudio virtual devices with `pactl` for Docker and headless setups, but it labels a different method the better approach: the virtual audio speaker and mic in the SDK itself. In C++ you assign them on the session context:

```cpp
session_context.virtualAudioSpeaker = new VirtualSpeaker();
session_context.virtualAudioMic = new VirtualMic();
```

So the `pactl` route is documented, while the guide prefers `virtualAudioSpeaker` and `virtualAudioMic` for Docker or headless use of the Zoom Video SDK for Linux.